An associate finds a handy chart summarizing several AI laws and asks whether the team can build its review straight from it.

The reg-gap-analysis skill in the AI Governance plugin of Anthropic's claude-for-legal repository takes a different route. It tells Claude not to rely on hardcoded reference tables for specific regimes and to research the currently operative text of each regulation in scope. Claude works out which obligations apply to the company's role, whether provider/builder, deployer, importer or distributor. It determines which tier the system falls into under the regime's own classification: prohibited, high-risk, limited-risk, minimal, or the regime's equivalent. It separates live dates from phase-in dates for each obligation, and looks for delegated acts, implementing acts or regulator guidance that affect interpretation.

Claude cites primary sources with pinpoint references, meaning exact articles or paragraphs, and flags ambiguity for attorney judgment.